# Schema or content? Sorting the parts of an extraction request

An application that needs named fields from free text can use structured outputs: the developer sends a JSON schema with the Claude API request, and Claude's response follows it. Such a request has parts that play different roles and that zero data retention (ZDR) treats differently.

Take this Pydantic model, written in Python for invoice extraction:

```python
from pydantic import BaseModel


class LineItem(BaseModel):
    description: str
    quantity: float
    unit_price: float


class Invoice(BaseModel):
    invoice_number: str
    date: str
    total_amount: float
    line_items: list[LineItem]
    customer_name: str
```

`Invoice` has five fields. Three are strings (`invoice_number`, `date` and `customer_name`), one is a float (`total_amount`), and one is a list (`line_items`). The date is deliberately shown as it is declared, a plain `str`.

Now sort the pieces:

| Piece | Category | Treatment under ZDR |
|---|---|---|
| The field `customer_name` and its type | JSON schema | Cached for up to 24 hours since last use |
| The line `Customer: Acme Corp` in the user message | Prompt | Not stored |
| The customer name that Claude returns | Output | Not stored |

ZDR eligibility for structured outputs is qualified, not unconditional. The schema is cached as the table shows, and restrictions apply to Covered Models.

The sorting works the same way for strict tool use, enabled by placing `strict: true` on a tool. It uses the grammar pipeline that structured outputs use and falls under matching terms. Prompts and Claude's outputs go unstored, the JSON schema alone is cached for as long as 24 hours after it was last used, and the Covered Models restrictions still hold.